Before a release, Kwame must prove that his team's MCP server really speaks the 2026-07-28 revision of the Model Context Protocol. A test that quietly drops back to the older handshake would pass even if the upgrade were broken, so he wants an obvious failure in that case.

The MCP Inspector's `modern` protocol era gives him this. The protocol era is the per-server `protocolEra` setting. With `modern`, the Inspector pins exactly version `2026-07-28` and has no fallback, so a server that is not modern fails loudly at connect.

The other two values would not prove anything here. `auto` falls back to `initialize` on any non-modern outcome, and `legacy`, the default, sends a plain `initialize` from the start. Kwame sets Protocol Era to `modern` in the web client's **Server Settings**, or passes `--protocol-era modern` to the Inspector CLI or TUI for a single run.